Lena is the only IP lawyer at a media company and touches every kind of IP matter. Her colleague Sam reviews software licenses only. Sam's setup was short, and Lena wonders why hers covers so much more.

Both ran the cold-start interview that configures the ip-legal plugin in Anthropic's claude-for-legal repository. In Part 1, the skill tells Claude to ask which IP areas the user works in and to record the answer in the `## IP practice profile` section of the practice profile. That answer calibrates everything afterward: Claude is to skip playbook questions in areas the user does not practice. Sam picked open source, so the trademark, patent and copyright playbook questions were dropped. Lena picked "All of the above," and when a user picks "all," the skill has Claude run every part of the interview.